A flaw that appears in a single test case may be a one-off problem, while a pattern running through several test cases points to a systematic issue with a prompt for Claude. The systematic issues are the ones to understand, and detailed per-case feedback helps you pin down which areas of the prompt need work. In Claude Academy's course Claude with Google Cloud's Vertex AI, this is how you analyze the results in a prompt evaluation report.